The Inspector tab named **Resources** lists what is attached to or stored in a Claude Managed Agents session. It covers mounted files, repos, memory stores along with per-session memory changes, files in `/mnt/session/outputs`, and skills under `/workspace/skills`. The Inspector is the side panel of the Console session viewer, toggled with `d`, and the viewer is limited to Developers and Admins.